**Q: We'd keep names out of the study database, obviously, but date of birth is fine under the clinical-trial-protocol skill, isn't it?**

No. Anthropic's clinical-trial-protocol skill (anthropics/healthcare repository) keeps dates of birth out and records only age. Names, addresses and medical record numbers are excluded too, and each participant gets a unique subject ID such as "001-001".

Electronic data sit on password-protected, encrypted servers, and physical records stay in locked filing cabinets in a secure area. Only authorized study personnel can access identifiable data. The site master log linking subject IDs to identities is kept separately in a locked location.

Data go to the sponsor by secure encrypted transmission, and routine transmissions contain no Protected Health Information (PHI). Identifiable data, for example for serious adverse event (SAE) reporting, are sent by secure methods.